When a request to Claude fails in a C# program, the handler may want to treat a rate limit error, a 5xx error and other API errors in different ways. Anthropic's official C# SDK has exception classes for this, among them `AnthropicRateLimitException`, `Anthropic5xxException` and `AnthropicApiException`. They are reached through a namespace devoted to exceptions, `Anthropic.Exceptions`.

```csharp
using Anthropic.Exceptions;

try
{
    // request to the Claude API
}
catch (AnthropicRateLimitException) { /* rate limit branch */ }
catch (Anthropic5xxException) { /* 5xx branch */ }
catch (AnthropicApiException) { /* other API errors */ }
```